A regional bakery chain generates allergen-label drafts in Azure Kubernetes Service (AKS) pods. Next month it adds an Azure Functions job that writes supplier emails, using a managed identity in the same Microsoft Entra tenant. Both call the Claude API through Workload Identity Federation, and the team asks whether the tenant's federation issuer needs to change.

The setting in question is `max_jwt_lifetime_seconds`, the longest Entra token lifetime (`exp` minus `iat`) the issuer accepts.

| Workloads in the tenant | Value |
|---|---|
| AKS Entra Workload Identity with default 60- to 90-minute tokens | `7500` |
| AKS plus managed identity workloads | `86400` |

Managed identity tokens carry up to 24 hours between `iat` and `exp`, so the bakery moves to `86400`, which covers both paths. The edit is made on the **Issuers** tab of the Claude Console's Workload identity page. In return, a leaked Entra token remains exchangeable for a longer time.